The Data Retention Notes in the usage reporting guide of the Zoom plugin for Claude (`partner-built/zoom-plugin` in `anthropics/knowledge-work-plugins`) list how long Zoom report data stays available. According to those notes, meeting and webinar reports are available for 12 months. Participant reports have a much shorter window and are available for 1 month after the meeting ends.